Suppose a Model Context Protocol (MCP) server runs its endpoint at `https://example.com/public/mcp` and publishes its authorization server locations at a well-known URI. It could put the metadata at an address that ends with the endpoint's path, `https://example.com/.well-known/oauth-protected-resource/public/mcp`. It could instead use the root address, `https://example.com/.well-known/oauth-protected-resource`, which carries no endpoint path. Version 2026-07-28 of the MCP specification accepts either location for the server's OAuth 2.0 Protected Resource Metadata (RFC 9728) document.